`items.inference_data_privacy.human_review` holds a Workspace's human review setting in the `anthropic_beta_workspaces` data source of the Anthropic Terraform provider. It contains one read-only string, `type`, whose available values are "disabled" and "enabled". A value of `disabled` is not enough on its own: human review is off only while the setting is `disabled` and Anthropic's approval stands. The parent attribute `inference_data_privacy` is read only when `betas` includes `efs-2026-10-01`.